**Q: Just starting out with Claude Cowork. Am I right that I can tell it the end result I want, instead of spelling out every step?**

Yes. With Claude Cowork, a version of Claude that works with your files and connected apps, you describe an outcome. Anthropic's Claude Cowork product guide gives two sample requests: "build me a quarterly planning deck" and "compare these five vendor proposals." Neither one lists a procedure. From a request like that, Claude plans the steps, executes them, and delivers something tangible across your files and tools. Your part is stating what should exist at the end, and the planning and execution fall to Claude.